**Q: Does MCP cover things like cancelling work or paging through results, or is that all on me?**

The protocol covers both. Besides its base protocol and its server and client features, version 2026-07-28 of the Model Context Protocol (MCP) specification includes seven additional utilities:

- progress tracking
- cancellation
- subscriptions
- completion
- pagination
- caching
- error reporting

Your two examples correspond to cancellation and pagination. Before designing a mechanism of your own for tracking progress, caching or reporting errors in an MCP client or server, check the matching utility, because the 2026-07-28 specification includes those as well.